**Worked example: three coding requests with Context7**

A developer has installed the Context7 plugin from the Claude marketplace. Context7 is an MCP (Model Context Protocol) server that delivers up-to-date, version-specific documentation and code examples into prompts. The developer has three jobs to do, and each calls for a slightly different prompt.

The first job is caching at a Cloudflare Worker. Current documentation is needed, so the developer writes the task and adds "use context7":

```
Configure a Cloudflare Worker script to cache JSON API responses. use context7
```

The second job is middleware for a Next.js project. The same phrase goes on this prompt:

```
Create a Next.js middleware that checks for a valid JWT in cookies. use context7
```

If the project depends on a particular Next.js version, the developer mentions that version in the prompt as well, because Context7 lets a user target specific versions that way.

For the third job, the developer wants documentation from one exact library and says so directly:

```
use library /supabase/supabase for API and docs
```

The plugin provides two main tools for this kind of work. Matching a library name to a Context7-compatible identifier is the role of `resolve-library-id`. Retrieving the documentation for a specific library is the role of `query-docs`. None of the three prompts above names either tool: the developer writes the task in ordinary language, adds "use context7" or the "use library" phrasing, and mentions a version where one is wanted.